A new install of a Claude Enterprise MCP tunnel stack should not reuse the certificate authority (CA) of a tunnel that was removed. Preventing that reuse is the reason for clearing each install's stored credentials once archiving is complete. Backups of those credentials should go as well, at the point when no install is using the CA. This cleanup is the fourth removal step, deleting the stored credentials.